**Who decides when regulatory feeds come back thin**

"A lawyer decides whether to accept lower-confidence sources; Claude does not decide for them." That principle applies in Anthropic's claude-for-legal repository when the feeds yield little or nothing for a regulator being watched. Claude is instructed to state what came back and ask before using its own knowledge or the web. The user can stop, widen the date window, switch to another feed or MCP, or approve a web search, whose results carry `[web search — verify]` and should be checked against the issuing authority's website before relying on them. The `reg-feed-watcher` skill calls this rule "No silent supplement".